# Troubleshooting: 404 `not_found_error` from the Messages API on an Older Claude Model

**Symptom.** An application that used to work against the Claude API now gets a 404 `not_found_error` from the Messages API.

**Possible cause.** The requested model has been retired, meaning it is no longer available and requests to it fail. Compare the model name in the request against these retired models. The dates are for Anthropic-operated platforms.

| Model | Deprecated | Retired |
| --- | --- | --- |
| `claude-sonnet-4-5-20250929` | September 30, 2026 | November 30, 2026 |
| `claude-opus-4-1-20250805` | June 5, 2026 | August 5, 2026 |
| `claude-opus-4-20250514` | April 14, 2026 | June 15, 2026 |
| `claude-sonnet-4-20250514` | April 14, 2026 | June 15, 2026 |
| `claude-3-haiku-20240307` | February 19, 2026 | April 20, 2026 |
| `claude-3-7-sonnet-20250219` | October 28, 2025 | February 19, 2026 |
| `claude-3-5-haiku-20241022` | December 19, 2025 | February 19, 2026 |

**Fix.** Replace the retired name with the model's recommended replacement or another active model. For `claude-sonnet-4-5-20250929`, the recommended replacement is `claude-sonnet-5-6`.

**Checking other services.** The same outdated name might be in use elsewhere. Open the Usage page in Claude Console at platform.claude.com/spending/api-usage, click **Export**, and read the downloaded CSV. Usage in that file is split by API key and by model, which shows the keys that have been calling older models. Look there for deprecated models too, since those still work but can be replaced before their retirement dates.